A network administrator is about to hand a new proxy address to the team that maintains Claude Code self-hosted runners. She wants to know in advance that those machines will accept the certificate on port 8443.

For the self-hosted Agent Proxy (public beta), the listener certificate has to verify from the runners' network using only `serving-ca.crt`, the certificate of the serving certificate authority (CA) created for the proxy. She copies that file to a machine in the runners' network and runs:

```bash
timeout 10 openssl s_client -connect <proxy-host>:8443 -CAfile serving-ca.crt -verify_hostname <proxy-host> -verify_return_error -brief </dev/null
```

Success prints `Verification: OK`. When the proxy is addressed by IP address and not by host name, she swaps `-verify_hostname` for `-verify_ip`.